**Q: Two leads, same score. What breaks the tie in lead-triage?**

The lead-triage skill in Anthropic's small-business plugin pulls several HubSpot contact fields for this purpose. Two of them measure authority: `jobtitle` and `hs_buying_role`. A third, `num_associated_deals`, counts deals linked to the contact, and a lead with pipeline attached outranks one without. A fourth, `hs_is_unworked`, flags untouched leads: a value of `true` means nobody has touched the lead yet.

The status field `hs_lead_status`, which the skill also uses to filter out Unqualified contacts, serves as a tie-break too. When top and bottom composite scores differ by less than 10 points, these fields form part of the ladder that orders leads instead of the score.